"Should we move the assistant to a different model?" The question lands on Dmitri, the technical lead for an online pharmacy-supplies shop's shopping agent, and he needs evidence before he answers. The commerce-evals skill in the commerce-builder plugin (anthropics/commerce-agents on GitHub) treats choosing or upgrading a model, which is the matter of commerce-architecture's model fields, as its own occasion in the run pattern.

On this occasion everything runs. That is wider than the regression set used on merges or the targeted set used while one flow is changing. The decision comes from the two failure sets placed side by side: the cases that failed with one model next to the cases that failed with the other. Dmitri does not settle it on the overall score, since the skill regards a topline moving a point between live runs as noise.